# Comparison: feature switches and compliance arrangements in effective settings

The Compliance API endpoint `GET /v1/compliance/organizations/{organization_id}/settings` mixes two kinds of Boolean, and they follow different rules about when they appear.

The first kind describes features. `cowork_enabled` reports whether members can use Cowork as a separate product, `chat_cowork_unified_enabled` reports unified Chat and Cowork, and `efficient_mode_enabled` reports whether efficient mode is on for that unified product. `group_skill_sharing_enabled` covers sharing skills and plugins with groups, and `inline_visualizations_enabled` covers interactive charts and diagrams in a conversation. A setting is left out of the response when the organization's administrators cannot change it, for example when it is not available to the organization.

The second kind reports a compliance arrangement with Anthropic and is an exception to that rule. `hipaa_compliance_enabled` ("HIPAA configuration") is always included and says whether the organization has the HIPAA configuration. Claude Enterprise organizations also receive these three:

- `hipaa_claude_code_cowork_restrictions_enabled` says whether the HIPAA configuration extends to Claude Code and Cowork in local mode.
- `hipaa_full_configuration_enabled` ("Unified HIPAA configuration") says whether it extends to unified Claude, Claude Code cloud sessions and other cloud features. While zero data retention applies to Claude Code, this value is false.
- `cmek_enabled` ("Encryption keys") says whether the organization uses a customer-managed encryption key (CMEK).

Each arrangement is reported at the organization level, so a retention setting on an individual workspace is not reflected.

Two more data settings sit nearby. `compliance_api_logging_enabled` ("Compliance API") reports whether the organization's activities are recorded for the Compliance API, and it is omitted on plans without that API. `frontier_data_use_enabled` reports whether the frontier services data use setting is on.